A single agent placed between a person and a group of tools is the whole design of one example in Anthropic's Claude Agent SDK recipes. The person addresses that one agent, and the agent is the component that calls the tools. This layout belongs to the Research Agent, documented in `claude_agent_sdk/research_agent/architecture_diagram.md` in the `anthropics/claude-cookbooks` GitHub repository, where the chain runs from User to Research Agent to Tools.